**Support reply: "Where do my web search options go in Claude Managed Agents?" (Java)**

*The question.* "Our Java agent runs a custom loop on the Messages API. Every request configures web search with `allowedDomains`, `userLocation` and `maxUses`, and we also have a custom tool that looks up orders. What happens to these if we migrate to Claude Managed Agents?"

*The reply.* A custom Messages API loop is one of two starting points with a migration path to Managed Agents (beta). The other is the Claude Agent SDK, and an existing agent can also be moved to a new model. If you deploy on Amazon Bedrock, read the guide Claude Managed Agents for Amazon Bedrock first, since parts of the general migration guidance do not apply there as written.

Four web settings carry over: `allowed_domains`, `blocked_domains`, `max_content_tokens` and `user_location`. Java and PHP spell them `allowedDomains`, `blockedDomains`, `maxContentTokens` and `userLocation`. You no longer repeat them per request. They are set once, on the `web_search` and `web_fetch` entries in the `configs` array of the agent toolset. Your domain list and location setting both move there.

Your `maxUses` setting does not survive the move. Managed Agents leaves three web search and web fetch fields unavailable: `max_uses`, `citations` and `cache_control`. Search your Java code for `maxUses`, `citations` and `cacheControl`, which are also the PHP spellings. Teammates working in C# or Go should look for `MaxUses`, `Citations` and `CacheControl`.

The order lookup stays with you. Built-in tools run by themselves inside the session sandbox, but a custom tool is declared with JSON Schema and executed by your client when the session sends an `agent.custom_tool_use` event.